**Self-check: predict what the Managed Agents reference loop does**

The exercises concern Anthropic's asyncio reference loop for custom tools in Claude Managed Agents (beta; Python 3.11+, `anthropic` 2.19.0+). `processed_at` is the event field that is empty while an event is only queued.

**1. A user approves a custom tool call and the send succeeds. Is the tool running?**
Not yet. The approval step only sends a `user.tool_confirmation` with `tool_use_id` and a `result` of `"allow"` or `"deny"`. Execution waits for a processed `allow` among the session's events.

**2. The same confirmation ID arrives twice, first without `processed_at`, then with it. Which copy counts?**
The second, as the top of the event handler shows:

```python
if event.id in seen:
    return
if event.processed_at:
    seen.add(event.id)
elif event.type == "user.tool_confirmation":
    return
```

The queued copy is ignored because the server can still drop it, and its ID is not stored, so the processed copy passes the duplicate check.

**3. A queued `user.message` is followed by its processed copy. How often is it handled?**
Twice. Only processed events enter `seen`; from then on, repeats from history or stream are skipped.

**4. A tool raises `ValueError`. What reaches the session?**
A `user.custom_tool_result` with `is_error` set to True and the error text in `content`, shaped as `[{"type": "text", "text": ...}]`. The loop continues. A tool that returns nothing produces the text `(no output)`.

**5. The session is archived before that result is sent.**
The refusal is logged and the event is dropped, as for any status under 500 other than 401, 403, 408, 409 and 429. A retry would get the same reply.

**6. The send returns 403 instead.**
The error is re-raised. Both 401 and 403 from `sessions.events.send` are fatal.